A person who believes that a user is infringing their copyright or other intellectual property can find reporting instructions at support.claude.com. Guidance on a neighboring task, which is how to report, block and remove content from Claude, is available on the same site in its own article. Both articles are part of the Claude Help Center collection called "Privacy and legal".